Felix, a contractor reading an unfamiliar C++ codebase, keeps seeing one service object obtained from another, which came from yet another. He wants a map of how deep this goes and where each piece comes from.

For the Zoom Windows Meeting SDK, the zoom-meeting-sdk-windows skill provides one. The skill belongs to the partner-built Zoom plugin in Anthropic's knowledge-work-plugins GitHub repository. It describes the SDK's services as a singleton hierarchy, a service tree that runs 4 levels deep, and documents it in `concepts/singleton-hierarchy.md` as a navigation guide for SDK services.

The map is useful because the first step of the skill's universal pattern is getting a controller, which follows the singleton pattern. On the skill's path for understanding the architecture, the hierarchy document comes second, right after the SDK Architecture Pattern document.